# When data arrives in the Claude Enterprise Analytics API

The Claude Enterprise Analytics API reports organization-wide engagement, adoption, and cost data for Claude Enterprise organizations. Its history has a fixed starting point: data exists only for dates on or after January 1, 2026. Within that range, the endpoints follow two separate freshness models.

**Engagement and adoption endpoints.** These cover user activity, activity summaries, projects, skills, and connectors. Each call returns a snapshot of the single day you name. A day's snapshot is typically ready by about 13:00–13:30 UTC on the following day, which is a 1-day lag. Before that time, the newest available day is usually 2 days before the current UTC date. These times are typical values. Upstream pipelines sometimes run late, and freshness differs from one query to another. The dependable signal is the API's own reply: asking for a day that is not ready produces a 400 error that names the most recent available day. A gap that lasts well beyond the usual lag normally points to a pipeline failure on Anthropic's side, and support is the place to take it if it persists.

**Cost and usage endpoints.** Token usage and cost figures typically show up within 4 hours of the activity that produced them, though the delay might reach 24 hours. The numbers can be revised afterward, and no date exists after which a month's values count as final. Every cost and usage response carries a `data_refreshed_at` timestamp. Anything later than that timestamp is incomplete, and data before it might be incomplete as well. When a request leaves out `ending_at`, the range ends at the current time or 31 days after `starting_at`, whichever comes first, so the range can extend beyond `data_refreshed_at`.